**If Claude makes a strict tool call that doesn't fit the schema, is the damage limited to that one call, or can it spill into other features in the request?**

It can spill over. On the Claude API, a call to a `strict: true` tool that doesn't match its schema, or that names a client tool missing from the request, can change the rest of that request.

Thinking is one area. Thinking that the response doesn't return can count toward your output token limit, and the response might include no more thinking blocks. Context management is another: compaction at a token threshold and tool result clearing might not run again until your next request. These effects are possible rather than certain, so a long-running agent should tolerate a request in which they occur.